**I switched spinner tips off in `~/.claude/settings.json`, yet they appear in one team repo and nowhere else. I thought my personal settings always won?**

They don't. In Claude Code, shared project settings (`.claude/settings.json`) rank above user settings (`~/.claude/settings.json`). If your team set `spinnerTipsEnabled`, the key for the one-line tips shown under the spinner, to `true` in the project file, Claude Code uses that value over your `false`.

That also explains the pattern you noticed. The shared file affects only people working in the folder that contains it, so tips show in that project while your user value still holds in the others. For a personal override in that repo, add `"spinnerTipsEnabled": false` to `.claude/settings.local.json`.